Context window space and sandbox start time are both worth protecting in a Claude Managed Agents (beta) session. One way is to limit every agent to the domain expertise its job requires. Each added resource places its instructions and metadata in the context window at a modest cost, and mounting more of them lengthens startup. The resources in question are skills, the reusable filesystem-based packages attached to agents.